**Beyond the numbers, does a skill-creator benchmark include any written commentary on the results?**

It does. The top-level `notes` field of `benchmark.json` holds freeform observations from the analyzer in Anthropic's skill-creator skill. The sample notes in `schemas.md` are illustrative and cover four kinds of finding: an assertion that passes 100% of the time both with and without the skill and so may not differentiate the skill's value, an eval with high variance that may be flaky or model-dependent, expectations that runs without the skill consistently fail, and added execution time weighed against an improved pass rate.

```json
"notes": [
  "Assertion 'Output is a PDF file' passes 100% in both configurations - may not differentiate skill value",
  "Eval 3 shows high variance (50% ± 40%) - may be flaky or model-dependent",
  "Without-skill runs consistently fail on table extraction expectations",
  "Skill adds 13s average execution time but improves pass rate by 50%"
]
```